**Python example of a chat loop with cache diagnostics?**

Cache diagnostics on the Claude API reports where a request diverged from the previous one. This Python SDK loop passes each response `id` into the next call:

```python
import anthropic

client = anthropic.Anthropic()
SYSTEM = "You are an AI assistant analyzing a large document. <document>...</document>"
messages = []
prev_id = None

for user_message in ["Summarize section 1.", "Now section 2."]:
    messages.append({"role": "user", "content": user_message})
    response = client.beta.messages.create(
        model="claude-opus-5-6",
        max_tokens=1024,
        cache_control={"type": "ephemeral"},
        system=SYSTEM,
        messages=messages,
        diagnostics={"previous_message_id": prev_id},
    )
    if (
        response.diagnostics is not None
        and response.diagnostics.cache_miss_reason is not None
    ):
        print(response.diagnostics.cache_miss_reason.type)
    messages.append({"role": "assistant", "content": response.content})
    prev_id = response.id
```

`prev_id` begins as `None`, which opts in on the first turn. Check both `response.diagnostics` and `cache_miss_reason` before reading `.type`, since either one can be `None`. After each call, append the assistant content to the history and update `prev_id`.